Hana's research tool analyses each Zoom video frame on a background worker, because the analysis takes too long to run the moment a frame shows up. She needs to keep hold of a frame after the arrival callback and let go of it once the worker is done.

The Zoom plugin's Linux Video SDK guide, in Anthropic's knowledge-work-plugins repository, handles asynchronous processing of a `YUVRawDataI420` frame with reference counting. The code first checks `data->CanAddRef()`, then calls `data->AddRef()`, queues the frame for background processing, and calls `data->Release()` later, after processing:

```cpp
void onRawDataFrameReceived(YUVRawDataI420* data) override {
    if (data->CanAddRef()) {
        data->AddRef();
        
        // Queue for background processing
        processing_queue_.push(data);
        
        // Later, after processing
        data->Release();
    }
}
```

The example writes `Release()` inline, but its comment places that call after processing, so Hana makes it when her worker finishes with the frame. The guide also warns that YUV frames can be large and memory needs careful management.